**Lost updates in a shared memory store**

A person opens a memory in an admin screen, a running session rewrites it, and the person then saves. Without a guard, that save could wipe out the session's write. Claude Managed Agents memory stores (beta) let the update state which content it was based on, expressed as a hash, and apply the change only while the stored content still matches. If it no longer does, the admin screen should reload the memory and try again from the new text. The guard is the `content_sha256` precondition on the update call.